Perpetual or indefinite confidentiality obligations are something to avoid in a non-disclosure agreement, the exception being trade secrets, which may warrant longer protection. Standard figures are 2-5 years for obligations that survive after the agreement terminates and 1-3 years for the agreement's own term. These ranges come from "Term and Duration," criterion 6 in the screening checklist of the triage-nda skill, which Anthropic ships in the Legal plugin of its GitHub repository anthropics/knowledge-work-plugins.